**Giving Claude an extra tool after a threaded chat has begun**

Ten turns into a conversation on a message thread (beta, Claude Messages API), an application decides Claude needs one more tool. The SDK thread helper rejects that turn, since neither the tool list nor the system prompt may differ once a response exists. The conversation has to move to a fresh thread, which costs one request carrying the whole history. A fork can take the change through `update` as long as it has sent nothing yet; the alternative builds the new thread from `params`. On Claude Sonnet 5.6 and several other models, old thinking blocks may then cause a 400.